A newspaper group runs a story-tagging tool in which Claude calls `tag_article` with a section and keywords. Its papers reach Claude through different providers, and the lead developer expects to need a separate argument validator for each provider that lacks schema enforcement.

Strict tool use, enabled with `strict: true` on a tool definition, is available with stable status on every one of these platforms:

* Claude API
* Amazon Bedrock, including bedrock-runtime
* Claude Platform on AWS
* Claude Models on Google Cloud, both Anthropic managed and Google managed
* Microsoft Foundry

A paper on any of them can rely on the feature to make tool inputs follow the JSON Schema in `input_schema`. The developer still needs to choose a supported model, such as claude-sonnet-5-6, and to remember that the guarantee applies when the stop reason is `tool_use`.